Identity & Access is an admin permission that a custom role can carry on Claude Enterprise plans. At either View or Manage, it unlocks the Groups page, the Roles page, and the Models page in organization settings. The Models page is where the default model and model access are found. View shows these pages read-only, Manage adds write access, and both apply only to members whose role is "Custom."